**Routing the local Microsoft 365 connector**

An office manager at an accounting firm asks Claude Desktop on 3P to read Microsoft 365 files, and the firm's IT contractor needs to know which route those calls take.

The local Microsoft 365 connector's calls to Microsoft use the app proxy, meaning the proxy from `egressProxyUrl` or `egressProxyPacUrl` if set (Claude Desktop 1.44121.1 or later), otherwise from the OS proxy settings. The app resolves it for the Microsoft Graph host at the moment it starts the connector.

Claude Desktop 20.24353.0 or later adds a case. If `egressProxyPacUrl` pins a PAC (proxy auto-configuration) script and the connector starts without a proxy, the connector follows the script for each host.

The contractor checks the script's answer for Microsoft Graph first. If the pinned script sends a connector host to a proxy that blocks it or requires a sign-in, requests can fail, so he allows the host there without a sign-in.